Having some evidence on file does not settle whether a marketing claim is supported. The questions that matter are who measured it, when, with what sample size and on an apples-to-apples basis or not. Comparative and implied claims call for closer scrutiny, and the currency of the rules needs checking because endorsement and review guides were recently updated and keep evolving. Anthropic's claude-for-legal repository gives Claude this guidance in the product-legal plugin's marketing-claims-review skill.